**A conversation on a new engineer's first day with a Claude Enterprise MCP tunnel**

*New engineer:* I have two certificate authority (CA) files that we could upload for our MCP tunnel in Claude Enterprise. One is a publicly trusted root. The other is an intermediate that our internal root signed. Which is better?

*Mentor:* Neither one qualifies. The tunnel needs a private, self-signed root, and its use has to be dedicated to the tunnel.

*New engineer:* So both get rejected?

*Mentor:* Only the public one. Anthropic refuses a publicly trusted root. The intermediate is the trickier case, because the upload finishes without an error. Then, if the tunnel has no other CA, each request fails.

*New engineer:* I assumed an accepted upload meant an acceptable CA.

*Mentor:* It doesn't prove that. A CA can upload successfully and still miss a requirement, so we also check any server certificate that we issue from it.

*New engineer:* Could I put the intermediate and our internal root together in one file?

*Mentor:* The file has to hold one certificate, PEM-encoded, with a size of at most 8 kB. Two certificates break that rule. And our internal root signs certificates for other systems, so it isn't dedicated to the tunnel either.

*New engineer:* Then I'll make a new root. What do I look at once it exists?

*Mentor:* Start with the `BasicConstraints` extension, which says whether a certificate is a CA. There are two conditions on it. The value must be `CA:TRUE`, and the extension must be marked critical. A root that shows `CA:TRUE` without the critical mark doesn't meet the requirement. After that, go through the remaining CA rows, such as the key, the signature and the validity dates.